**Q: After upgrading the SDK, my check for `credential-exposure` in Claude Enterprise Plugins API results stopped matching. I now get `credential_exposure`. What changed?**

Most likely the new release stopped sending a beta header. When a Plugins API request includes `anthropic-beta: ce-plugins-2026-09-01`, the values in a plugin's `content_scan.reason` field come back with hyphens where they would otherwise have underscores. That is how `credential_exposure` becomes `credential-exposure`.

Certain releases of the SDK and the `ant` CLI attach this header automatically. Moving to a release that omits it switches you to the underscore spelling, even though your own code is unchanged. Update the comparison to the underscore form, or accept both spellings if your jobs run on mixed releases.